Rosalind supports Claude users at a company on an Enterprise plan whose organization is set up with zero data retention (ZDR). A friend at another firm describes caution banners and blocked uploads, yet Rosalind has never seen either when her colleagues add outside skills. She asks whether something is misconfigured.

Nothing is broken. The banners her friend sees come from skill and plugin scanning, which checks third-party skills and plugins for malicious content at upload or edit. That feature doesn't apply to organizations using customer-managed encryption keys (CMEK), zero data retention (ZDR), or HIPAA configurations. In those organizations, skills and plugins install without the added scan. Rosalind can tell her colleagues that a smooth install in their setup doesn't mean a scan approved the file.